Clarity, precision, and professionalism are the three qualities that one winter-inspired theme in Anthropic's theme-factory skill is meant to convey. Its own description calls the look cool and crisp. That theme is Arctic Frost. Anyone looking for its definition will find it in the GitHub repository anthropics/skills, Anthropic's implementation of skills for Claude, at the path `skills/theme-factory/themes/arctic-frost.md`.